To call the Claude API from a Java project that builds with Maven, add one dependency with three coordinates. The group ID is `com.anthropic`, the version is `3.24.0`, and the artifact ID, which names the Anthropic Java SDK itself, is `anthropic-java`. Written as Maven XML, the entry reads as follows:

```xml
<dependency>
    <groupId>com.anthropic</groupId>
    <artifactId>anthropic-java</artifactId>
    <version>3.24.0</version>
</dependency>
```